# Decision guide: tuning how the Claude Code Discord bot listens and answers

These questions map common wishes onto keys in `access.json`, the configuration file of the Discord plugin for Claude Code in anthropics/claude-plugins-official.

**Should people be able to call the bot by a phrase instead of an @mention?** Add the phrase to `mentionPatterns`. The key is an array of regexes, and a match against any of them counts as a mention. Matching is case-insensitive, so one pattern covers both "hey claude" and "HEY CLAUDE":

```json
{
  "mentionPatterns": ["^hey claude\\b"]
}
```

**Should senders see that their message arrived?** If so, give `ackReaction` an emoji such as "👀", and the bot will react with it upon receiving a message. If the reaction is unwanted, set the value to `""`, which disables it.

**How large may each piece of a long answer be?** Discord refuses messages above 2000 characters, so long replies get divided into chunks. `textChunkLimit` is the threshold for that division, and 2000 is the hard ceiling.

**Is it acceptable to break a paragraph in the middle?** Choose `length` for `chunkMode` when cutting exactly at the limit is fine. Choose `newline` when splits should favor paragraph boundaries.

**How should the chunks attach to the original message?** `replyToMode` has three options. Use `first` to thread only the first chunk, `all` to thread each one, or `off` to send every chunk as a standalone message.

All five keys can be changed from the assistant session with `/discord:access set <key> <value>`, for example:

```
/discord:access set ackReaction 🔨
```